A spreadsheet at an online coding school estimates the cost of grading assignments with Claude Opus 5.6. Every request repeats the same rubric, and the spreadsheet's author assumed only one price adjustment can count per request, so it picks the largest and ignores the rest.

That assumption is wrong for the Claude API. Prompt caching multipliers, the rates for storing and retrieving repeated prompt content, stack with other pricing modifiers. Those include the Batch API's 50 percent discount for asynchronous work and the data residency multiplier, 1.1x for US-only inference on Claude 4.6 and later models.

On Claude Opus 5.6, a cache read is 0.05x of the $4 base input price, or $0.20 per million tokens; the multiplier differs on other models. With `inference_geo: "us"`, that read becomes $0.22. Grading submitted through the Batch API gets the batch discount together with cache pricing.